**Is the `azure.workload.identity/use` label enough on its own, or does something else have to match it?**

It needs a partner. For Entra Workload Identity on Azure Kubernetes Service (AKS), which pods use to federate with the Claude API, the pod must carry the label and also run as a service account annotated with the managed identity's client ID:

```yaml
apiVersion: v1
kind: ServiceAccount
metadata:
  name: claude-inference
  namespace: inference
  annotations:
    azure.workload.identity/client-id: <IDENTITY_CLIENT_ID>
---
apiVersion: v1
kind: Pod
metadata:
  name: inference-worker
  namespace: inference
  labels:
    azure.workload.identity/use: "true"
spec:
  serviceAccountName: claude-inference
  containers:
    - name: app
      image: your-registry/inference-worker:latest
```

Once both pieces are there, the `azure-workload-identity` webhook injects three variables: `AZURE_FEDERATED_TOKEN_FILE` (the path to the projected service account token), `AZURE_CLIENT_ID` (read from the annotation) and `AZURE_TENANT_ID`.